**I'm building a research summarizer. Claude should reason before it answers, point back to the documents, and in another step return structured data. Does going through Amazon Bedrock's InvokeModel/Converse endpoint cost me any of those?**

All three capabilities are supported for Claude on that endpoint, which is called `bedrock-runtime`. The reasoning step corresponds to thinking, pointing back to your documents is the citations feature, and the structured data step is structured outputs.

One related limit affects a document-based tool like yours. The `bedrock-runtime` endpoint does not accept URL sources for documents and does not support the Files API, so the material to be summarized can't come in by either route. Thinking, citations and structured outputs themselves need no substitute on this endpoint.